**I've never written an MCP server. What does the smallest stdio one look like with v2 of the MCP TypeScript SDK?**

It is a function that builds a server, plus one call that serves it. In the pattern from the mcp-builder skill in Anthropic's anthropics/skills repository, `createServer()` constructs a `McpServer` with a name and version, registers tools on it and returns it. You then hand the function itself to `serveStdio`.

```typescript
import { McpServer } from "@modelcontextprotocol/server";
import { serveStdio } from "@modelcontextprotocol/server/stdio";

function createServer(): McpServer {
  const server = new McpServer({ name: "example-mcp-server", version: "1.0.0" });
  // register tools here with server.registerTool
  return server;
}

serveStdio(createServer);
```

Note the two import paths: `McpServer` comes from `@modelcontextprotocol/server`, and `serveStdio` comes from `@modelcontextprotocol/server/stdio`. You never call `createServer()` yourself, because `serveStdio` calls it once for the stdio connection.